A QA-minded analyst runs an AI investigation on the same alert on Monday and again on Thursday, and the two runs take different routes. His instinct is to file a defect.

Anthropic takes a different view for CLUE (Claude Looks Up Evidence), the detection and response platform its security team built with Claude. Non-determinism means the same input does not always produce the same process. According to Anthropic, traditional security tooling treats that inconsistency as a bug, while CLUE treats it as a feature. The same alert might get investigated differently on different days, and Anthropic considers that fine, because sometimes the second path finds something the first missed. Each of those runs leaves an auditable transcript of what Claude examined.